To decide whether a Claude Managed Agents webhook delivery can be trusted, a Rust program needs two pieces of the incoming request: its headers and its body in raw form. Those two values are the only arguments of the SDK's verification call. Managed Agents is in beta, so the path to that call starts at `client.beta()`, continues to the webhooks resource and ends at `verify`:

```rust
// body: raw request body; headers: headers of the same request
let event = client.beta().webhooks().verify(&body, &headers)?;
```